A campground's reservation site runs on PHP, and its developer wants the chat assistant to recall which pitches returning guests liked. A colleague's Python project had a dedicated base class for saved notes, and he expects the same.

For Claude's memory tool, where the application executes file operations that Claude requests, PHP takes a generic route: he writes a handler closure and wraps it in `BetaRunnableTool`. Go and Ruby have no memory helper, so their examples run the tool-use loop themselves.

The example stores in all three languages choose the operation by reading `command` from the `input` of the `tool_use` block:

```json
{
  "command": "view",
  "path": "/memories/notes.txt"
}
```

Those stores are in-memory demonstrations. The campground's version needs real storage and must reject paths outside `/memories`, a check the examples leave out.